Campaign chats in a tabletop role-playing companion run for hours. The developer delivers rule changes as `role: "system"` entries in `messages`, expecting cheaper requests, yet input costs keep climbing with every turn.

A mid-conversation system message in the Claude Messages API preserves an existing cached prefix, but it does not create one. Prompt caching is opt-in. A request with no `cache_control` field caches nothing, and each call pays the regular input token price for the entire conversation.

There are two ways to opt in: an explicit breakpoint, or automatic caching through the top-level field, shown here with the Python SDK, where `history` is the app's message list:

```python
import anthropic

client = anthropic.Anthropic()

response = client.messages.create(
    model="claude-opus-5-6",
    max_tokens=1024,
    cache_control={"type": "ephemeral"},
    system="You are the game master's assistant.",
    messages=history,
)
```

Once the conversation meets the minimum cacheable prompt length, a request that appends a rule change reads the earlier turns from cache.